**Q: Poking around the Claude Agent SDK email agent demo, I'd like to see everything the UI State system knows about without guessing IDs. Is there some way to enumerate it?**

Yes, three GET endpoints return lists in the email agent demo (anthropics/claude-agent-sdk-demos):

```
GET /api/ui-states
GET /api/ui-state-templates
GET /api/component-templates
```

The first, `/api/ui-states`, lists all UI states, meaning the stored data that components display. The second, `/api/ui-state-templates`, lists the UI state templates, which are the definitions that give a state its ID, name, description and initial state. The third, `/api/component-templates`, lists the component templates. When you want one particular state instead of a list, the endpoint is `GET /api/ui-state/:stateId`.